**Timeline: how Vapi built Composer**

Composer is the Claude-powered assistant that lets users of Vapi, an enterprise voice agent platform, build agents through natural language. Claude's case study of Vapi describes these stages.

**Before Composer.** Activating a new customer depended on documentation, example code and Vapi's field engineering team. According to CEO Jordan Dearsley, technical users got to a prototype in a day or two, while everyone else landed in support, in a sales conversation, or logged out. Vapi's target became signup to working voice agent in under 30 minutes for a non-technical user, using natural language alone.

**The first evening.** Dearsley built the first working prototype in a single evening on the Claude Agent SDK, a collection of tools for building agents on top of Claude Code. The SDK reduced the agent-loop and context-management code the team had to write.

**Scaling to production.** Dev Seth, Manager, Product Engineering, said the first version was "a single giant system prompt with tools bolted on," and that the prompt took more than 50 percent of the context window before any user message came in. A modular design with a runtime router, shared chat kernel and pluggable UI shell fixed this. Adding Composer to a new product surface fell from around 700 lines of frontend code to around 30.

**General availability.** Five engineers led by Seth took Composer from the overnight build to general availability in 2.5 months.

**Reported results.** Composer users proved 2x more likely to reach 10 call minutes and nearly 3x more likely to reach 100 call minutes than users who didn't engage it. After a failed first call, users who engaged Composer were 3x more likely to reach deep activation instead of churning.